Hana, a QA analyst, reviews code that builds a small token-count setting for a Claude request. The code gets the number by subtracting one count from another, and she notices the result could dip below zero. She wants to know which values are allowed.

The object is `BetaInputTokensClearAtLeast` in the Claude beta Messages API, and it has two fields. The `type` field is the string `"input_tokens"`, and `value` is a number with a minimum of 0. Zero is therefore within range, and a negative result from the subtraction is outside it.

Hana asks the developer to clamp the figure before building the object:

```python
def clear_at_least(count):
    return {"type": "input_tokens", "value": max(0, count)}
```

Her test cases confirm that `type` is always `"input_tokens"` and that `value` never falls under 0.